**How to step into a Claude Managed Agents session from the terminal**

A Claude Managed Agents session that uses the auto permission policy will sometimes stop and wait. Under that policy the server evaluates every agent or MCP tool call and either runs it, denies it, or pauses for the user's approval, and the pause happens when the server can't decide. The ant CLI offers a way to respond to those pauses from the command line.

**Check the version.** The command described here arrived in version 1.32.0 of the ant CLI.

**Connect to the session.** The command is:

```
ant beta:sessions connect
```

It follows a session live. While connected, you can do two kinds of things: send messages into the session, and allow or deny tool calls that are waiting for a decision.

**Open the Console's session viewer if you prefer it.** Add the `--web` flag:

```
ant beta:sessions connect --web
```

With `--web`, the command opens the Console's session viewer, served locally.

**Review what the server decided.** Calls that the server ran or denied on its own did not wait for you. To see how they were handled, look at the session's tool use events, which under the auto permission policy report how each call was evaluated.

Anthropic announced both the auto permission policy and this command in its changelog on September 10, 2026, in an entry listed for API accounts.